The `disabled` thinking type is invalid on Claude Fable 5.2 (`claude-fable-5-2`). This Messages API setting returns a 400 error no matter which effort level accompanies it:

```text
thinking: {type: "disabled"}
```

Claude Opus 5 differs, accepting it when effort is `high` or lower. Claude Fable 5.2 always runs adaptive thinking, where the model decides when and how much to think. Delete the field, rely on lower effort levels to hold down token spend, and reconsider `max_tokens`, which counts thinking together with response text.